**Q: Structured outputs in the C# SDK: first version?**

Version 10.0.1 of the Anthropic C# SDK, released on 2025-11-18, added support for structured outputs. At that point the feature was a beta, so what 10.0.1 supported was the structured outputs beta. The 12.0.0 release on 2025-12-10 listed support for the structured outputs beta among its features again, but 10.0.1 was the earlier release to carry it. Note that 10.0.1 also included breaking changes, among them the move from `DateTime` to `DateTimeOffset` and flattened service namespaces, so plan for those if you upgrade from a 0.x release.